# The Three Building Blocks of an MCP Server

A Model Context Protocol (MCP) server is a program that makes specific capabilities available to AI applications through standardized protocol interfaces. A file system server gives access to documents, a database server answers data queries, a GitHub server handles code management, a Slack server handles team communication, and a calendar server handles scheduling.

Whatever its domain, a server offers its functionality through three building blocks: tools, resources and prompts. They differ in what they do and in who controls them.

**Tools belong to the model.** A tool is a function. The model calls it in response to what the user asked for, and the server runs it. Tools are the active part of a server: they can write to a database, call an external API, modify a file or set off other logic. Searching flights, sending messages and creating calendar events are typical tools.

**Resources belong to the application.** A resource is a passive source of data that offers read-only access to information used as context. File contents, database schemas and API documentation fall in this category. An application uses resources to retrieve documents, access knowledge bases or read calendars.

**Prompts belong to the user.** A prompt is a pre-built instruction template that directs the model to work with particular tools and resources. "Plan a vacation", "Summarize my meetings" and "Draft an email" are examples.

Calendars show the contrast well. Reading a calendar changes nothing and supplies context, so it is a resource under the application's control. Creating an event on that calendar is an action, so it is a tool under the model's control. "Summarize my meetings" is a template of instructions, so it is a prompt under the user's control.